**The `claude_tag` SDK namespace**

`client.beta.organization.claude_tag` is the SDK namespace that exposes the endpoints of the Claude Tag API, a beta API available only to Claude Enterprise organizations for managing Claude Tag in Slack. These SDK languages spell the namespace differently:

| Language | Namespace |
| --- | --- |
| TypeScript | `client.beta.organization.claudeTag` |
| C# and Go | `client.Beta.Organization.ClaudeTag` |
| Java | `client.beta().organization().claudeTag()` |
| PHP | `$client->beta->organization->claudeTag` |
| Rust | `client.beta().organization().claude_tag()` |

In each spelling the order is the same: beta, then organization, then Claude Tag.